A scheduled re-warm repeats a `max_tokens: 0` request on a timer to keep a Claude prompt cache entry alive. It is needed only when traffic has gaps longer than the TTL, the entry's lifetime. Real requests that arrive more often than every 5 minutes keep the cache warm unaided, so no interval re-warm should be added. For bursty traffic with long idle gaps, re-warm just under the TTL, or switch to `ttl: "1h"` and re-warm less often.